**Q: I've been working through a stack of Claude Academy courses today and now a quiz won't open. Did I use up my attempts? Is there a cooldown?**

Attempts can't run out. Quiz retakes in Claude Academy are unlimited, and ordinarily no waiting period applies, so you can go again immediately after a miss.

One condition does close a quiz for a while: reaching the daily limit on completion badges, the badges Academy issues for passing a course's quizzes. If you've earned enough of them today to hit that limit, the quiz becomes available again at midnight US Pacific time. Note the time zone, since it isn't necessarily your local midnight.